A full run for a medical device or drug ends in one markdown document containing the whole protocol. The separate section files are joined into that document in Step 5, the last step of the workflow. The clinical-trial-protocol-skill in Anthropic's anthropics/life-sciences repository treats this file as its final deliverable and reports its path as `waypoints/protocol_complete.md`.